Which installer goes first when a cloud sandbox needs both Rust and Ruby tooling? In Claude Managed Agents (beta), the alphabet decides, so `cargo` runs ahead of `gem`. The full sequence begins with `apt` and continues through `cargo`, `gem`, `go` and `npm` to `pip`. All of this installation happens before the agent uses the sandbox, and it is driven by the environment's `packages` field.